**Troubleshooting: cost rose after a model or effort change on the Claude Messages API**

*Symptom.* During a cost-reduction effort you changed the model or the effort setting, and spend went up. The result looks as though the new configuration is simply more expensive to run.

*Check the prompt cache before blaming the model.* A lever change can silently turn a healthy cache into a cost regression that resembles model behavior. Open the responses and see whether `cache_read_input_tokens` is still nonzero. Also confirm that cache breakpoints remain set and that nothing dynamic sits in the cached prefix.

*If you switched models.* Claude's prompt cache is scoped per model, so good cache reads on the previous model don't vouch for the new one. Verify the cache again on the model you moved to.

*If you changed top-level effort in the middle of a conversation.* On the Messages API, the top-level effort setting shapes the rendered prompt. Changing it mid-conversation can therefore invalidate all or part of the cache.

*Fix for the effort case.* The Messages API also has a per-message form of effort, which keeps the cache when effort changes. It does so only on the models and `thinking` settings that accept it, so confirm that your model and `thinking` setting qualify before relying on it.

*Prevention.* Repeat the health check after every model or effort decision, and at each step when walking through model and effort combinations. When reads drop, identify the exact invalidator before recording the cost of that configuration.